Couples using a wedding-planning app attach venue brochures, and the C# developer is adding a "keep this for" dropdown with four choices: 15 minutes, one day, one month and one year.

The dropdown maps onto `FileUploadParams.ExpiresInSeconds` in the Claude Files API, but two choices fall outside its range. The Anthropic C# SDK property takes a whole number of seconds, no fewer than 3,600 (1 hour) and no more than 7,776,000 (90 days). Fifteen minutes is too short and a year is too long. A workable menu offers 3,600, 86,400 (one day), 2,592,000 (30 days) and 7,776,000.

Counting begins when the file is uploaded, and the value is fixed from then on. Messages that reference an expired file fail, and expiry isn't a guaranteed-deletion control. Uploads use `client.Files` with no beta header, on SDK 12.41.0 or later.